The log from Hiro's fitness-streaming backend shows only bare numbers: a 7 after one call and a run of 8s inside a loop. He wants readable names before he starts debugging.

These values come from `ZoomVideoSDKErrors`, the error enum of the Zoom Video SDK for Linux. The API reference in the Zoom plugin, kept in Anthropic's `knowledge-work-plugins` repository, opens the enum with these general codes:

```cpp
ZoomVideoSDKErrors_Success = 0,
ZoomVideoSDKErrors_Wrong_Usage = 1,
ZoomVideoSDKErrors_Internal_Error = 2,
ZoomVideoSDKErrors_Uninitialize = 3,
ZoomVideoSDKErrors_Memory_Error = 4,
ZoomVideoSDKErrors_Load_Module_Error = 5,
ZoomVideoSDKErrors_UnLoad_Module_Error = 6,
ZoomVideoSDKErrors_Invalid_Parameter = 7,
ZoomVideoSDKErrors_Call_Too_Frequently = 8,
ZoomVideoSDKErrors_No_Impl = 9,
ZoomVideoSDKErrors_Dont_Support_Feature = 10,
ZoomVideoSDKErrors_Unknown = 100,
```

Hiro's 7 is `ZoomVideoSDKErrors_Invalid_Parameter`, and each 8 is `ZoomVideoSDKErrors_Call_Too_Frequently`. The general codes run consecutively from `Success` at 0 to `Dont_Support_Feature` at 10, then jump to `Unknown` at 100. Every name carries the prefix `ZoomVideoSDKErrors_`.